Working late on a clinic-scheduling product, front-end developer Aisha takes a screenshot of a "Continue with Claude" button, samples its colors with an eyedropper and starts tracing the logo by hand. Her company's remote connector has a Verified listing, and the login page needs the button so that people who signed up with Claude can get back in.

None of the tracing is necessary. For signing in with Claude, a beta option for connectors, developers copy the button's HTML and CSS from the Claude buttons documentation. The same place provides the button colors and the logo file. Aisha chooses the light or the dark button, copies its HTML and CSS into the login page of her authorization server, and sets it next to the other login options. She keeps an allowed phrase, such as "Continue with Claude" or "Log in with Claude".